To provide lab instrument file conversion for an organization in Claude.ai, an Organization Owner on Team or Enterprise goes to the organization's skills and plugins. The add button sits at the top, and it is used to upload a skill as a ZIP. The file to upload is the one for the `instrument-data-to-allotrope` skill, after confirming that the skills and code execution switches are on.